**Q: Canopy frontend stack and versions?**

For Canopy, the sample project management app specified in prompts/canopy/BUILD_PLAN.md of Anthropic's archived riv2025-long-horizon-coding-agent-demo repository, the frontend framework is React 18. Vite 6 is the build tool, chosen for its fast dev server and optimized static builds. Styling uses Tailwind CSS v4 through the @tailwindcss/vite plugin, and React Router v7 handles client-side navigation.

State management is divided in two. React Context with useReducer holds complex state, while React Query manages server state.